The `user` role is where finished subagent output lands when a Claude Fable 5.1 lead agent keeps working during delegation. Because the tool that started the subagent has already returned, the harness holds off until the subagent's result is ready and then passes it to the lead in a later `user` message. This applies to each subagent the lead has started in a coding agent that does not force the lead to wait.